Rosa administers software at a creative agency and is writing an internal note on what the team's Claude setup can call when it works with their project and finance records. She wants the exact names of the tools that handle records and reports. The Productive connector for Claude lists seven tools with "resource" in the name and two with "report":

```
create_resource
update_resource
delete_resource
describe_resource
load_resource
query_resources
search_resource

describe_report
query_report
```

A tool here is a named operation the connector exposes to Claude. Rosa notes that `query_resources` is plural while `search_resource` and the other resource tools are singular, so she copies the names as the Productive listing spells them.